# Questions and answers: which proxy did each part of Claude Desktop on 3P receive?

Claude Desktop on 3P (third-party inference) resolves proxies separately for the app, the agent (the Claude Code engine that runs sessions) and the sandboxed shell (where commands in a task execute). Two files in the app's logs directory show the results.

**Did the proxy pinned from managed configuration take effect in the app?**
Search `main.log` for a startup line such as `[egress-proxy] pinned to fixed proxy at proxy.example.com:8080; OS proxy settings ignored`. When a PAC (proxy auto-configuration) script was pinned, the wording is `pinned to PAC script at …`.

**Which proxy was the agent given?**
`main.log` records it the first time and whenever it changes, in a line like `Resolved system proxy for Code sessions: http://proxy.example.com:8080`.

**Were proxy variables applied from Claude Code managed settings?**
If so, `main.log` has a line naming the variables that were set or replaced, together with the settings file they came from.

**Did the built-in GitHub connector get a proxy?**
Find the `[github-mcp] bundled server connected` line in `main.log`. Seeing `HTTPS_PROXY` listed under `envKeys` means a proxy was handed to the connector.

**Where is the sandboxed shell's proxy logged?**
In `cowork_vm_node.log`, in the same directory. A key pinned when the sandbox started appears as `[VM:start] guest egress pinned to fixed proxy at …`, or with `PAC script at …` for a script.

**Why do sandbox commands skip the proxy when a PAC script is in use?**
One cause is that the sandbox never downloaded its copy of the script. The line `[VM:start] PAC fetch from … failed (…); guest connects directly` in `cowork_vm_node.log` confirms it.